**Completed (`completed`): visible on manual controls only**

A Completed attestation appears in the Claude Compliance API's Security posture response only when it belongs to a manual control. There, while in effect, it produces `status` `attested_completed` and `rating` `passed`. On an automatic control the response never includes it. With one in effect, a passing check keeps the `status` it earned, and a failing check is reported as `failed` and rated `failed`, even when the check by itself would have given `review`. The Security posture page labels that last case Passed.